With Inference hooks, the check on a governed request happens inline: after the request leaves the client and before the model runs. Anthropic waits for a verdict from the Claude Enterprise organization's AI security server, the HTTPS service that evaluates the request, and inference proceeds on `allow`. The Compliance API has no place in that sequence. It acts after the fact, retrieving records of activity that has already taken place.